If a workload's attempt to trade its JWT for an Anthropic access token fails, one cause to check is workspace membership: the service account (the non-human identity the token acts as) must belong to the workspace the token is scoped to. After a successful exchange, rate limits and usage attribution come from that same workspace, just as they would for an API key. Both behaviors are part of Workload Identity Federation on the Claude API.